A consultant who advises software teams has followed a guide on measuring what an AI coding assistant returns, and along the way she found an improvement worth sharing. She wants to credit the author in her notes and learn how to send the suggestion. The Claude Code ROI Measurement Guide, in the GitHub repository anthropics/claude-code-monitoring-guide, was written by Kashyap Coimbatore Murali. According to its README, the guide "is based on real-world implementation experience," and readers with additional insights or improvements are invited to create an issue or a PR (pull request). The consultant therefore has two routes in that repository: she can open an issue that describes her insight, or submit a PR with the improvement to the guide on return on investment for Claude Code.